**The `Ask` and `Placeholder` render sites**

`Ask` and `Placeholder` are render sites, places in Claude Code's interface where a mod (plugin extension code) can draw. Claude Code 2.1.333 added both on November 30, 2026. At `Ask`, a mod explains a tool's permission prompt by drawing above it. At `Placeholder`, a mod sets the empty prompt's dim example line. The release also put an "Example prompts" switch in `/plugin` that turns the "Try …" examples off.